The Claude Academy lesson "AI's impact and your discipline", part of the course on teaching AI Fluency, treats an educator's disciplinary expertise as essential for navigating the disruptions that AI brings. It defines that expertise as an understanding of the field's core values, methods, and ways of thinking. The lesson adds pedagogical expertise and assessment expertise to it, and names the three together as the foundation for meaningful AI integration.